**Q: I assumed skill-creator just writes a SKILL.md once and hands it over. Is that all it does?**

No, the draft is an early step in a loop. The `skill-creator` skill, from the anthropics/claude-plugins-official repository, begins with deciding what the skill should do and roughly how, then writing a draft. Next come a few test prompts, run on Claude with access to the skill, and Claude helps the user evaluate the results both qualitatively and quantitatively.

The skill is then rewritten based on the user's feedback, along with any glaring flaws that the quantitative benchmarks reveal. That cycle repeats until the result is satisfactory. The last stage is to expand the test set and try again at larger scale.